**Desktop extensions compared with remote connectors**

Desktop extensions give Claude Desktop access to local resources that remote connectors cannot reach. They are installable packages whose Model Context Protocol (MCP) server runs locally on the user's machine. When Claude needs to read or manipulate something on that machine, such as files or a locally installed tool, a desktop extension is the choice over a remote connector.